**Claude Code warns me at startup that my subagent descriptions are too long. I assume it dropped some of my agents to fit?**

It didn't drop any. The startup warning appears when the combined descriptions of your subagents, not counting the built-in ones, go past 15,000 tokens, and Claude Code still loads every subagent after showing it.

The warning is worth acting on anyway. Claude reads each subagent's `description` field to decide when to delegate, and those descriptions take up context, so they should be brief. Trim the `description` fields and move the detail into each subagent's system prompt, which loads only when that subagent actually runs.